**Traditional ML moderation: setup and change costs next to Claude**

Traditional machine learning (ML) moderation is costly at two stages. Setting it up takes significant engineering resources, ML expertise and infrastructure spending. Changing it once established is laborious and data-intensive. Claude compares favorably at both stages: a moderation system built on it can be operational in significantly less time and at a much lower cost, and it adapts to added or revised policies with no extensive relabeling of training data.